**Since self-hosted Claude Managed Agents runs on our hardware, nothing ever crosses the network boundary, correct?**

No, some data can leave. Risk detection, the feature that has Claude review your agents' sessions every day for risky behavior, is one example. Each check sends the content of every session that it reviews to your inference provider, including any credential that appears in a tool result.

For the wider picture, read the guide "Data and access in self-hosted Claude Managed Agents" at https://platform.claude.com/docs/en/managed-agents/self-hosted-data-and-access. It describes two things: what leaves your network, and who can reach the server. Use it when you draw your network diagram or decide whether to turn on risk detection.